Sonnet 5.5 became Claude Code's default model on Microsoft Foundry in version 2.1.332, dated November 25, 2026. A team on Foundry therefore needs either a deployment of that model or a setting that names a model it already has. Deploying `claude-sonnet-5-5` covers the first route. For the second route, the team names one of its deployed models in `ANTHROPIC_DEFAULT_SONNET_MODEL`.